# Schema sketch: one evidence table for three platforms

A company that uses Claude Platform, Claude Platform on AWS, and Claude Models on Google Cloud (Anthropic managed) wants a single table for flagged messages read through the Safety Cases API. That API is a beta part of the Compliance API, and each read returns an object of type `compliance_review_item`.

**Common columns.** These copy the object's top-level fields: `item_id`, `organization_id`, `workspace_id`, `created_at`, `content_expires_at`, and `user_profile_id`. The nested `actor`, `read_reason`, and `details` objects are stored whole. `details` contains `type`, `message_id`, `model`, `content`, and `content_unavailable_reason`.

**No closed enums.** Anthropic can introduce new `actor`, `read_reason`, and `content_unavailable_reason` types, so those columns accept any value. `safeguards_review` is one `read_reason` type.

**Cloud sender columns.** Both cloud platforms report the sender as a `federated_actor`, with different provider fields:

| Platform | Field | Content |
| --- | --- | --- |
| AWS | `provider.signed_principal` | ARN of the IAM principal, signed by AWS |
| AWS | `subject` | Identifier of the caller |
| Google Cloud | `subject` | Identifier of the caller |
| Google Cloud | `provider.project_number` | Number of the project |

AWS rows keep both values. When an AWS `subject` is a role session's ARN, the session name might be the caller's own choice.

**Session column.** On Claude Platform, messages from Claude Managed Agents sessions get a session ID column, filled from `details.content` just as it would be from a Transcript file (the file that Anthropic writes for a message to the workspace's Case bucket). Reads of some such messages return a 404 error, and for those rows the ID comes from that Transcript file.